**Q: My no-change control reruns the grader on existing outputs and looks very stable. Good enough for gating a Claude eval hill-climb?**

Not if a stochastic build lies between the lever you are changing and the score, for example when the app first generates an artifact that is then evaluated. A control, meaning unchanged code scored alongside the candidate, must re-run that build and not just the scorer. Otherwise the build's variance goes unmeasured. A proper control re-run also gives you, for free, an estimate of the same-environment flip rate: how often results flip with nothing changed. Treat that rate as a noise floor, and don't set your keep gate (the margin required to keep a change) inside it.